**What's the step size for Claude API ramp limits? I want to hardcode it in my scheduler.**

Don't hardcode it, because there is no single fixed value. A ramp limit caps how fast your organization's token usage on a model can grow, and it has two parameters: the step, which is how far above your recent per-minute peak you can go, and the starting amount, which is the floor the limit never drops under. Both differ from model to model, and both can change.

The place to find your numbers is the 429 error itself. Its message usually gives your current ramp limit, the step, and your rate limit. Log that message, and don't assume that all three values are present every time.